**How to draft a purchase order under the inventory-planner skill**

These steps follow the instructions that the inventory-planner skill in Anthropic's Small Business plugin gives Claude for writing a purchase order (PO) once the owner has said yes to drafting it.

1. **Make one PO per vendor.** A buy list that covers two vendors yields two documents.
2. **Number it the owner's way.** If the owner already has a PO numbering scheme, follow it. Ask the owner rather than starting a new series.
3. **Add the dates.** The PO carries its own date and a requested delivery date based on lead time.
4. **Fill in ship-to and bill-to.**
5. **List the line items.** Each line has a SKU, a description, a quantity, the pack or unit of measure, a unit price and an extended price (the quantity multiplied by the unit price).
6. **Price each line from the last known price, and say when that price is from.** A price from four months ago is fine to work with. The trouble comes from presenting a price as current when it is not, which sets up a later argument over the variance between the PO and the bill.
7. **Leave unknown prices blank.** Where no price is known for an item, do not guess, because the vendor will price it.
8. **Add up the order.** Show the subtotal, the expected freight and the total.
9. **Close with the owner's details.** These are the owner's terms, payment method and contact.